**Why some request changes keep part of the cache**

Altering a Claude API request does not always discard all cached work. New message content leaves cached tools and system text usable, while a modified tool definition wipes out everything. The difference comes from layering: tools sit on top, the system prompt comes next, and messages come last, and damage only spreads downward from the layer that was touched. These layers are the three prompt-cache tiers (tools cache, system cache, messages cache), and the rule linking them is the invalidation hierarchy.